**Q: My script exits on the first `session.status_idle` it sees, and sometimes the agent clearly wasn't done. Is there a special exit rule for async tools in Claude Managed Agents?**

There is no special rule, but your script is missing half of the ordinary one. The check for leaving the stream loop on an idle, called the idle-break gate, is the same whether or not the session was created with async tools:

- At an idle with `requires_action`, keep reading.
- At any other idle, stop.

Exiting on every idle cuts out at `requires_action`, where the loop should continue. What async tools do change is when you answer tool calls: handle each one as its event arrives, because the session stays `running` while other work can continue, and an idle for a waiting call might never come.